**Worked example: an MSA with an auto-renewing Order Form**

Suppose a contracts manager runs `/commercial-legal:review`, from the Commercial Counsel plugin in Anthropic's claude-for-legal repository, on a Master Services Agreement (MSA) that has an auto-renewing Order Form attached.

The skill allows several review skills to apply to one agreement, and this pairing is among its listed combinations. The MSA goes to vendor-agreement-review. An Order Form with auto-renewal belongs to the group of titles handled by saas-msa-review (along with Subscription, SaaS, Cloud Services, and Software License with recurring fees), so that skill is added as an overlay on vendor-agreement-review.

If the team's `confirm_routing` setting is `true`, Claude is told to show its plan using this template and wait:

```
I'm going to review this as: [agreement type(s)].

Documents identified:
- [Main agreement title] → [skill]
- [Exhibit A title] → [how it will be handled]
- [Exhibit B title] → [how it will be handled]

Sound right? (yes / no — or tell me what I got wrong)
```

Any correction from the manager is applied before work continues. With the setting at `false`, Claude would proceed silently and record the routing at the top of the memo.

Claude is then instructed to follow both workflows fully, run them in sequence and merge the results into one memo rather than two. Should an issue exceed the reviewer's authority under the matrix in the plugin's CLAUDE.md, the escalation-flagger skill is invoked to route it and draft the ask.

Because auto-renewal was found, adding the agreement to the renewal register is among the follow-ups offered. The others are a stakeholder summary for the business owner, a redline .docx with tracked changes, and a record in the contract lifecycle management (CLM) system if one is connected.